**I'm writing my own HTTP wrapper for the Claude API. Which header parameters does the batch cancel endpoint take?**

`POST /v1/messages/batches/{message_batch_id}/cancel`, the Cancel a Message Batch endpoint, accepts two header parameters, and both are optional strings: `anthropic-version` and `anthropic-workspace-id`.

A direct call to `api.anthropic.com` can set the first like this, alongside its authentication header:

```bash
curl https://api.anthropic.com/v1/messages/batches/$MESSAGE_BATCH_ID/cancel \
    -X POST \
    -H 'Content-Length: 0' \
    -H 'anthropic-version: 2026-10-21' \
    -H "Authorization: Bearer $ANTHROPIC_API_KEY"
```

The second appears in the Claude Platform on AWS form of the request, written as `-H "anthropic-workspace-id: $ANTHROPIC_AWS_WORKSPACE_ID"`. The batch ID itself is not a header. It goes in the URL path as `message_batch_id`.